Version `text_editor_20250728` of the Claude API text editor tool was released by Anthropic on July 28, 2025. The update did two things. It fixed some issues found in previous versions of the tool, and it added `max_characters`, a parameter that controls the truncation length when viewing large files. The parameter was optional, so developers could use this tool version with or without setting it.